**The agent's turn ended, yet the multi-agent job is still going**

A developer using Claude Managed Agents (beta) may see an agent finish its turn, or move on to an unrelated task, shortly after launching a review of hundreds of files. The review has not been dropped. Jobs launched through dynamic workflows are executed by the server in the background, so the agent need not wait for them. That background execution, in which many agents work in phases, is called a workflow run, and it continues after the turn ends.